The lagging indicator for the requirements and design play in Claude Academy's AI-native SDLC playbook is requirements rework after build starts. It is measured by counting commits to spec.md, the requirements and design spec Claude writes, that are dated after the first commit of plan.md, the plan file, for the same change. The Git log gives this count directly.